**`tool_reference` names in web_fetch URL filters**

A `tool_reference` entry identifies one tool inside an `only` or `except` list under the web_fetch tool's `url_sources` in Claude Managed Agents (beta, `anthropic-beta: managed-agents-2026-04-01`). Those lists decide which tools' results supply URLs the agent may fetch. The entry's `name` is a string of 1 to 128 characters. It is compared exactly, which means upper and lower case letters count as different: `lookup_order` and `Lookup_Order` are two separate names.

```json
{"type": "tool_reference", "name": "lookup_order"}
```